To point a Plugins API read at another Claude Enterprise organization under the same parent, start from the organization UUID displayed in claude.ai's settings; the form prefixed with `org_` is valid too. The key has to be one that can read linked organizations. Only `GET` requests can be directed this way, because write operations reject the option. The ID goes in the `organization_id` query parameter.